**Enforcement status, programs and eligibility lists for user profiles**

Filtering a listing by enforcement status, reading `enforcement_status`, `enforcement_actions` and `programs`, and listing, retrieving or downloading eligibility lists all became available in Python on 2026-12-07. They arrived in Anthropic Python SDK 2.18.0 on the beta user profiles resource. After that release, the resource matched the fields of its generally available counterpart with `policy_attestations` as the extra field, no longer sent a beta value unless given one, and still offered its enrollment URL method.